**Q: I saw "Beta, to Core" next to an MCP extension. What does that label mean, and is it a promise?**

It tells you two things: the extension is at the Beta stage, and its intended destination is the core specification. Each Beta extension in the Model Context Protocol (MCP) states where it is meant to end up, and the two choices are **Stable** (staying an extension, with behavior fixed within a protocol revision) or **Core** (promotion into the core specification).

Treat it as an intention and not a guarantee, because the destination may change while the extension is in Beta. MCP Tasks is listed as "Beta, to Core", for instance, while Skills over MCP is listed as Beta with its destination not yet stated.